**Why does my session still say `running` when no thread is doing anything?**

That is expected in Claude Managed Agents (beta) when the agent uses dynamic workflows. A workflow run, which the agent starts to handle work with many pieces across its own threads, keeps the session `running` for as long as the run itself is running, even while none of its threads is working. During that time only one kind of `session.status_idle` can arrive: one with `requires_action`, meaning no thread is working and one is waiting on your client.

An idle run does not hold the session in `running`. Once every open run is idle, the session can report `idle`, either at the budget (`budget_reached`) or after an interrupt.